A training manager at an agency has to introduce a new AI tool to creative staff who have never written code and do not want to leave the software they know. He asks how another agency structured this.

Brainlabs, a media agency, organized its deployment in two layers, according to Anthropic's case study. Claude Cowork was the foundation, where employees hand off recurring tasks inside their existing tools and pick up finished work. Skills, the reusable automations employees wrote for specific kinds of work, were the layer on top. As Cowork went live across the workforce over four weeks, Brainlabs ran workshops that walked strategists, planners and creative leads through how Claude could plug into the tools they were already using. The workshops started from each audience's current tools, so people learned where Claude fit into work they already did.